**Q: I recall Zoom also has official Video SDK samples for its UI Toolkit and for an auth endpoint, beyond the framework quickstarts. Am I remembering right?**

You are. The framework-integrations guide in the Zoom plugin for Claude (anthropics/knowledge-work-plugins) includes both among Zoom's official sample repositories. The UI Toolkit sample for React is `videosdk-zoom-ui-toolkit-react-sample`, at https://github.com/zoom/videosdk-zoom-ui-toolkit-react-sample, on branch `main`. The Auth Endpoint sample is `videosdk-auth-endpoint-sample`, at https://github.com/zoom/videosdk-auth-endpoint-sample, also on branch `main`. The guide lists the UI Toolkit sample separately from its React entry, `videosdk-react`.